**Q: A teammate said every cloud account has to be linked before it can send user profile IDs to Claude. Is that true on Claude Platform on AWS, or on Claude Models on Google Cloud (Anthropic managed)?**

Your teammate is describing platforms such as Amazon Bedrock, where each AWS account that sends IDs is linked to the organization that creates the profiles. Claude Platform on AWS and Claude Models on Google Cloud (Anthropic managed) have no such step when the profiles, which represent your end customers, were created in your own organization on the platform receiving the requests. You link nothing first. That holds only for profiles created in that same organization, so don't assume it covers profiles that another organization created.